Claude Managed Agents has six native safety rails listed in the design notes for the launch-your-agent skill:

- `always_ask` permission policies
- the `limited` networking allowlist
- `read_only` memory
- the `max_iterations` bound on an Outcome (default 3, maximum 20)
- a per-session `budget`, which is a hard cap on one session's list cost
- a workspace spend limit

The notes, kept in cma-primitives.md, call these rails first-class and recommend using them instead of hand-rolled guardrails.